**I'm an admin for Claude for Government. One of our members has no Import & export page in Claude Desktop, and another sees a message that import is off. What should I do?**

Start by confirming that each member's Claude Desktop is up to date. Importing from Claude for Government Web (the web app) requires version 4.29.0 or later, with a restart after updating.

If the app is current and the **Import & export** page in **Settings** is still missing, or the page says import is off, contact your Anthropic representative. The same step applies to both members, since a missing page and an import-is-off message are handled alike once the version has been ruled out.